**Decision guide: default or custom component paths in a Claude Code plugin**

Component path fields in `plugin.json` (`commands`, `agents`, `hooks` and `mcpServers`) tell Claude Code where a plugin keeps those parts. The manifest reference in the plugin-structure skill (plugin-dev plugin, anthropics/claude-plugins-official) gives four recommendations that help decide how to set them.

*Does the standard layout fit?* Then keep it. The reference says to use defaults when possible, because that minimizes configuration. Its minimal example, `{"name": "hello-world"}`, relies entirely on default directory discovery.

*Do some components belong together?* Organize them logically by grouping related ones. The reference's "Complete Plugin" sample, a full configuration with all features for a fictional plugin called "enterprise-devops", sets all four path fields:

```json
{
  "commands": [
    "./commands",
    "./admin-commands"
  ],
  "agents": "./specialized-agents",
  "hooks": "./config/hooks.json",
  "mcpServers": "./.mcp.json"
}
```

An array holds the two command directories, whereas a single string suffices for the agents directory. All five paths are relative and start with `./`. In the full sample these lines follow `name`, `version`, `description`, `author`, `homepage`, `repository`, `license` and `keywords`.

*Did you depart from the standard layout?* Document the custom paths and explain why the non-standard arrangement is used. A plugin that moved its hook configuration to `./config/hooks.json`, as the sample does, would record the reason for that location.

*Are the paths settled?* Test path resolution, and verify it on multiple systems instead of one machine.